Tool inputs in Claude for Outlook, as sent to a custom OpenTelemetry collector, can include three kinds of content. Drafted emails contribute their body and any recipients and subject Claude sets. Drafted meeting invitations contribute title, attendees, time, location, and body. Notes Claude saves to its scratchpad are included as well. The add-in keeps those scratchpad notes on the user's device for later conversations, and they can name other people and give their email addresses.